**Runbook: refreshing a price catalog behind a cached Claude sales assistant**

*Scope.* The assistant calls the Claude Messages API with four prompt cache breakpoints (blocks marked with `cache_control`): tool definitions, standing instructions, the catalog as retrieved (RAG) documents, and the conversation. The catalog occupies its own `system` text block, directly after the cached instructions block.

**Step 1. Check the model.** If the assistant runs on a Claude model with preserved thinking, do not rewrite earlier content in a conversation that is under way. A request with such an edit can be answered with a 400 error when it sends thinking blocks back. For those conversations, put the new prices in a new message.

**Step 2. Limit the edit.** Where the catalog block is replaced, touch nothing above it. Its separate breakpoint exists so that the knowledge base can be updated while the tools and instructions stay cached.

**Step 3. Know the reach of the change.** Invalidation runs forward from the edit: the altered segment and all later ones are lost, and earlier ones survive.

| Changed | Segments reused |
|---|---|
| Catalog documents | Two: tools, instructions |
| Earlier conversation content | Three: tools, instructions, documents |

A catalog swap therefore costs the conversation segment too, even though no message was altered.

**Step 4. Confirm recovery.** After the request that carries the new catalog, send a follow-up within the cache lifetime that adds only a new user message, with the fourth breakpoint on that message. In its usage, `cache_read_input_tokens` should include tools, instructions, catalog and previous conversation. `cache_creation_input_tokens` should include just the previous assistant turn and the new user message.